Workspaces is a feature of the Anthropic API Console that Anthropic introduced on September 10, 2024. The company presented it as a way to help developers efficiently manage multiple Claude deployments. The announcement, titled "Workspaces in the Anthropic API Console" and filed under the Claude Platform product, summarized the feature in one line: "Workspaces make it easier for developers to manage multiple Claude deployments at once."